`sandbox_egress_restricted` is a `403` error code in the Plugins API for Claude Enterprise organizations. It concerns where the request came from: a sandbox in which Claude runs code, where that sandbox has restricted network access. The fix is to send the request from outside the sandbox. Reading the code in `error.details.error_code` separates this cause from other `403` causes, such as a key that lacks the required scope.